**Onboarding steps for a new engineer on a Claude Platform on AWS team**

Claude Platform on AWS is the Anthropic-operated Claude API reached through an AWS account. AWS handles authentication, IAM access control and billing. These steps cover a newcomer's first day.

1. **Give the engineer an IAM identity with suitable permissions.** A hand-written policy is often unnecessary, because AWS supplies five ready-made managed policies for common access patterns. Search IAM for the prefix `Anthropic`. Every name also ends in `Access`:
   - `AnthropicReadOnlyAccess`
   - `AnthropicInferenceAccess`
   - `AnthropicLimitedAccess`
   - `AnthropicSelfHostedEnvironmentAccess`
   - `AnthropicFullAccess`

2. **Check the two STS permissions.** Any principal (an IAM user or role) that calls the API, whether with SigV4 or an API key, needs `sts:GetWebIdentityToken` and `sts:TagGetWebIdentityToken`. The gateway uses them to obtain a JWT that it forwards to Anthropic. Administrator access covers both actions, and so does each of `AnthropicFullAccess`, `AnthropicLimitedAccess` and `AnthropicReadOnlyAccess`. If the team uses a custom policy instead, that policy has to list both actions. A missing one produces a 403 `permission_error` that names the denied action, regardless of which `aws-external-anthropic` actions are allowed.

3. **Show the engineer how to reach the Claude Console.** The Claude Console lives at platform.claude.com, and customers of Claude Platform on AWS sign in to it by way of the AWS Console.

4. **Explain which site answers which question.** Usage, cost and workspaces are visible in the Claude Console. Anything about the subscription or billing is managed in AWS Marketplace.

5. **Confirm the account-level prerequisite.** Outbound web identity federation must be enabled once for each AWS account that has not used Claude Platform on AWS before. Until then, every request fails with a federation error.